The review-contract skill in Anthropic's Legal Productivity Plugin is invoked with a slash command followed by the contract:

```
/review-contract <contract file or URL>
```

It accepts the contract in three ways. One is a file upload in PDF, DOCX or another document format. Another is a URL pointing to a CLM (contract lifecycle management system), to cloud storage such as Box, Egnyte or SharePoint, or to another document system. The third is contract text pasted directly into the conversation. When no contract arrives, the skill tells Claude to prompt the user for one.